**Worked example: what one backfill run writes to disk**

A platform engineer backfills the Activity Feed of the Claude Compliance API, walking toward older activity by passing a saved `last_id` as `after_id`:

```bash
curl --fail-with-body -sS -G \
  "https://api.anthropic.com/v1/compliance/activities" \
  -H "x-api-key: $ANTHROPIC_COMPLIANCE_ACCESS_KEY" \
  -H "anthropic-version: 2026-10-21" \
  --data-urlencode "limit=5000" \
  --data-urlencode "after_id=activity_01DeFgHjKmNpQrStUvWxYzAb"
```

The run pages until `has_more` is `false` and produces two kinds of output.

**Per record.** Every exported activity is stored with provenance metadata for chain of custody, meaning a trail that shows where the copy came from. The four items are the source endpoint (`/v1/compliance/activities`), the query parameters of the request, the run timestamp, and a content hash of that record.

**Per run.** One log entry attests that the export completed. It holds the starting cursor (`activity_01DeFgHjKmNpQrStUvWxYzAb` here), the terminal `last_id` at which the traversal ended, the number of records exported, the run timestamp, and the `request-id` of the final page.

Suppose the job fails while storing its third page, after part of that page has been written. The engineer retries, and the feed returns activities that are already in the store. This behavior is within the feed's guarantee, which is at-least-once and not exactly-once: a correctly paginated traversal delivers every activity, and a retry after a partial failure may deliver some of them again. Because the store is keyed on the activity `id` field, the repeated activities are recognized and dropped, and each one ends up stored a single time.